**Why is Claude Code so vague on Bedrock? "AWS authentication failed" tells me to refresh credentials and also to check permissions. Which one is it?**

Claude Code can't tell. Amazon Bedrock reports an expired security token as a 403, and it reports an authorization denial as a 403 too, for instance an `AccessDeniedException` caused by a missing IAM permission.

A credential refresh fixes an expired token and can't fix the other causes, so the message offers both remedies: refresh first, and "if credentials are current, check AWS permissions and model access." When a refresh changes nothing, look at the IAM permissions attached to your identity and at whether the selected model is enabled for your account and region.